**The effort sweep closes a Claude Fable 5.2 migration**

An effort sweep compares effort levels, which govern how deeply the model thinks, on your own evals. Repeat it after moving from Claude Fable 5 to Claude Fable 5.2 rather than reusing the old result. Two related tasks accompany it: take fresh cost and latency baselines, and review the system prompts, skills and other instructions carried over, since they were designed for earlier models.